A runner pool key is one of the Claude Code credentials tracked by the `claude_code_credential_revoked` activity in the Claude Compliance API feed (`GET /v1/compliance/activities`), where its `credential_type` value is `runner_pool_key`. Revoking such a key does not stop at the key. Every runner token and every session token delegated from that runner pool key is revoked along with it.